**Anthropic has a general OAuth parameters reference and a separate one for sign-in. If they say different things about a Claude Platform OAuth request, which do I trust?**

For a sign-in request, follow "Sign-in scopes, tokens, and claims" wherever it differs from the general "OAuth endpoints and parameters" reference. The sign-in reference is an addition, so you use the two together. Take the endpoints, parameters and rules from the general reference, and let the sign-in reference override them at any point of conflict.

That precedence is stated for sign-in requests specifically. Claude Platform OAuth is a beta, so the endpoints, parameters and behavior described in these references can change.